A text-adventure game by Marcus runs for hundreds of turns. He shortens old history by asking Claude to "summarize so far" and pasting the reply back as a fake message.

The beta Messages API offers a dedicated call. Setting the `compaction` parameter on `POST /v1/messages` makes the call a compaction request:

```json
"compaction": {"type": "summarize"}
```

The conversation in `messages` is summarized, and the response holds only the resulting `compaction` block, with `stop_reason` `"compaction"`. It contains no story reply, so Marcus should not show it as the next game turn. In later requests he sends that block first in `messages`, in place of the messages it summarizes, followed by newer turns.

One restriction applies: `compaction` cannot be combined with `context_management`, so his compaction request must leave that parameter out.